# Worked example: parallel subagents on the Claude Messages API in Python

An insurance agent built on Opus 5.5 needs three facts from a claim record before deciding the claim: the reporting delay, the number of prior claims in the 36 months before the loss, and whether a police report exists. No lookup depends on another, so each can go to a subagent, which on the Messages API is simply another request with its own `messages` array.

The Claude Cookbook's latency demo (November 2026) did this as follows. `reply` sends a conversation, appends the answer and returns the seconds taken; `text` extracts the last reply's text. `SUBAGENT` is a configuration for Haiku 5.5 at low effort, `CLAIM` holds the record, and `QUESTIONS` lists the three lookups.

```python
from concurrent.futures import ThreadPoolExecutor

def subagent(question):
    messages = [{"role": "user", "content": f"{CLAIM}\n\n{question} Answer in one terse line."}]
    return reply(SUBAGENT, "You are a claims assistant.", messages), text(messages)

with ThreadPoolExecutor(max_workers=len(QUESTIONS)) as pool:
    found = list(pool.map(subagent, QUESTIONS))
findings = "\n".join(f"{q}\n{answer}" for q, (_, answer) in zip(QUESTIONS, found, strict=True))
messages = [{"role": "user", "content": f"{CLAIM}\n\nSubagents' findings:\n{findings}"}]
```

The orchestrator, meaning the main agent, receives those joined findings in one user turn and makes the decision. Each subagent got the claim, one question and a one-line system prompt. The underwriting manual went only to the orchestrator, since looking up a fact doesn't require it.

Medians over five runs, with every request at low effort:

| Setup | Answers | Decision | Total | Correct |
|---|---|---|---|---|
| Opus 5.5 answering in turn | 6.8s | 3.1s | 9.5s | 5/5 |
| Haiku 5.5 subagents in parallel | 1.5s | 4.2s | 5.7s | 5/5 |

The lookups sped up because they ran side by side on a faster model. The decision step got slower, yet the whole task took ×0.60 as long. Latency varies with service conditions, so repeated runs may differ.